During a cleanup of a fitness-coaching app, a reviewer flags one line as dead weight: the app never asks Claude to "run code", it only wants Word documents with training plans, so why is a code-running tool in the request?

The line has to stay. The app makes those documents with an Agent Skill, a folder of instructions, scripts, and resources, and Skills run inside the code execution environment. Any Messages API request that lists Skills in `container` must also include the code execution tool in its `tools` array. In Python, the two arguments travel together:

```python
container={
    "skills": [{"type": "anthropic", "skill_id": "docx", "version": "latest"}]
},
tools=[{"type": "code_execution_20250825", "name": "code_execution"}],
```

This dependency limits the model choice as well. Because Skills need code execution, the request should use a model listed in the code execution tool's API support section.